**Tool-definition changes and model switches**

Tool-definition changes and model switches invalidate all three tiers of the Claude API prompt cache: tools, system and messages. For tools, adding one, removing one or merely reordering the top-level `tools` list is enough. These two are the only changes that force a full cache rebuild on every model. Changes to `thinking` or `effort` can also reach all three tiers, but only on models that render the thinking configuration ahead of tools and system.